Drivers extend their parking by chatting with a city app, where Claude Opus 5 triggers the charge through a function with tightly defined inputs. A reviewer asks the developer which parts of Anthropic's advice on mismatched and streamed calls this payment flow has to follow.

The function uses strict tool use on the Claude API, switched on with `strict: true` on the tool. Two parts of the strict tool use guidance describe only models later than Claude 5.5: what happens when a call doesn't match, and how strict tool calls stream. Claude Opus 5 belongs to the Claude 5.5 and earlier group, so those descriptions don't cover it.

The exception is the warning about when to run tool calls, which applies to all models. Related troubleshooting advice also holds for Claude Opus 5: run tools only when the stop reason is `tool_use`.